**Q: Runner vs. session in self-hosted Claude Code. Same process?**

No, they are parent and child. In a Claude Code self-hosted environment (public beta on Team and Enterprise plans, off by default), the runner is the long-lived process you deploy. It registers with the environment, which is the named group of runners that sessions get routed to, then receives a runner token and polls for sessions.

A session is one Claude Code task. Someone starts it from claude.ai, the mobile app, or another Anthropic surface such as a scheduled task or an agent. When the runner claims a session, it spawns a child Claude Code process, and that child runs the task.